**Confirming that legacy code was left alone, without version control**

File times compared against `PREFLIGHT.md` are what show that nothing in `legacy/` was changed during a modernization; the check invokes no version-control tool. The same automated step reports which §7 questions and exit criteria in the modernization brief remain unticked. Ticking them is a person's decision, and Claude is instructed to leave every one alone. Both jobs are done by the proof pack, the scripted verification behind the Code Modernization plugin's `modernize-verify` command.